A pet food maker's sales staff use a vendor's Claude-based proposal writer, and the company applied to Anthropic from the link that this vendor sent. Approval came through. Now a developer there is building an internal product-lookup bot that calls the Claude API directly, and she has started gathering registration details for a second application.

She can stop. The approval for Enterprise Frontier Safeguards (EFS), a beta program, that came from the vendor's link also covers requests that the company sends to Anthropic itself. What differs is the setup. For the proposal writer, the vendor connects the bucket and key and turns EFS on. For the lookup bot, she follows the Finish setup steps on the main EFS apply page. EFS remains for the organization's internal use only, unless Anthropic approves the company to offer it to customers.